**Q: Components of Delegation in the AI Fluency framework?**

There are three, as taught in Claude Academy's AI Fluency Framework Foundations course. Delegation is the competency of deciding how work is shared between you and AI, and it breaks down as follows:

- **Problem Awareness** is understanding your goals and the work needed to reach them.
- **Platform Awareness** is knowing what different AI systems can do.
- **Task Delegation** is dividing the work strategically between yourself and AI.

The first concerns the work, the second concerns the AI systems, and the third concerns the actual split of tasks.